A developer on a real-estate listings product logs every request that his service sends to the Claude API. Those home-made logs show what his own code did, but they can't tell him whether somebody at Anthropic later opened any of that content.

Access Transparency on Claude Platform supplies that missing record. Each time someone at Anthropic views the organization's data, and Access Transparency covers that access, the organization gets an `anthropic_access` event. The events arrive in the Compliance API Activity Feed. To read them on Claude Platform, he needs the Compliance API on and a Compliance Access Key or Admin API key that can read the feed.

He should describe the record accurately on his internal dashboard. Access Transparency does not cover every piece of data in an organization, so the list of `anthropic_access` events shows views within its coverage and says nothing about data outside it.